**Q: Are borders really required in the Excel models Claude builds with the dcf-model skill, or are they a nice-to-have?**

They are required. The dcf-model skill, part of the model-builder plugin in Anthropic's financial-services GitHub repository, guides Claude through building discounted cash flow (DCF) valuation models in Excel, and it states that "models without professional borders are not client-ready." It sets three border weights: thick at 1.5pt, medium at 1pt and thin at 0.5pt. Thick lines frame major parts of the model, medium lines separate sub-sections, and thin lines surround data tables. Individual cells inside a table get no borders at all, which the skill says keeps tables clean and scannable.